**`collection.delete_many({})` in the Claude and MongoDB RAG tutorial**

`collection.delete_many({})` is a PyMongo call that deletes every existing record in a MongoDB collection. The Claude Cookbook tutorial "How to build a RAG system using Claude and MongoDB", published March 6, 2024, runs it in Python just before ingesting its tech news data, so that ingestion begins with a fresh collection. The target there is `hacker_noon_tech_news` in the `tech_news` database, and anything already stored in that collection is removed.

```python
db = mongo_client["tech_news"]
collection = db["hacker_noon_tech_news"]
collection.delete_many({})
```